# Troubleshooting: Auto mode rules in Claude Desktop on 3P do not behave as deployed

This entry covers `autoModeRules`, the managed-configuration object in Claude Desktop on 3P (third-party mode) that tells Auto mode what an organization trusts and adds block and allow rules. Auto mode is the mode where Claude decides which actions need approval.

**The rules have no effect on some devices.** Check the app version first, since the key exists from 6.28899.2. Then check how the value arrived. The key is consent-required: when a bootstrap server delivers it, it applies only after the user approves it, unless machine-scoped device management set that server's address. The `trustBootstrapDelivery` key overrides that default. No approval is needed when the value comes from an MDM profile, the local configuration file or the Enterprise Admin Console.

**Auto mode has switched off after an edit.** Suspect a malformed value, for example an object containing a member the app does not know. Auto mode stays off on the user's device until the value is fixed. Compare the object with the format of `autoMode` in Claude Code's settings, which it must follow, and confirm that it fits within 16,384 characters.

**An exception in `allow` does not unblock an action.** Look for a matching `hard_deny` line. An `allow` line is able to overrule `soft_deny` only.

**An action is blocked or allowed by a rule you did not write.** Your lists are one of several inputs. They are joined with the app's own rules, the user's, and those in the device's Claude Code managed settings, so review those as well.